**Q: Why does OpenAI's Apps SDK come up in discussions of MCP Apps? I thought it had nothing to do with MCP.**

It is built on MCP. SEP-1865 (created 2025-11-21), the proposal for MCP Apps, noted that OpenAI's Apps SDK launched in November 2025 and lets developers build rich, interactive applications inside ChatGPT using the Model Context Protocol as its backbone. The proposal cited that launch as further validation of the demand for rich UI experiences within conversational AI interfaces. MCP Apps, the MCP extension that lets servers deliver interactive user interfaces to hosts, drew on this work: the Apps SDK's architecture significantly informed its design, as did the architecture of the community project MCP-UI.